**Finding when a stored OAuth access token expires**

After an OAuth access token for an MCP server is stored in a Managed Agents vault (beta, Claude API), the token itself never comes back, but its expiry can. The returned credential's `auth.expires_at` gives that moment as an RFC 3339 date-time, and the field is left out when the expiry is unknown. Alongside it are `mcp_server_url`, which names the server, an optional `refresh` object for credentials that support token refresh, and `type: "mcp_oauth"`. This form of `auth` is called `BetaManagedAgentsMCPOAuthAuthResponse`.